The error ``a `tool_result` that holds a `tool_reference` block`` in the Claude Messages API has separate fixes for an async call's progress update and for a late result that ends the call. In a progress update, remove the `tool_reference` blocks, and remove the whole result if nothing else is in it. Should that empty the `user` message, hold the request back and send the call's next result when it's ready. In a late result that ends the call, remove the blocks and, if `content` is now empty, add short text saying how the call ended.